**Q: If I say yes to comparing current against proposed in the rebalance review, I'm also agreeing to have something saved in my library, yes?**

A: Yes. The portfolio-rebalance-review skill in Anthropic's Claude for Financial Advisors plugin requires the offer to compare current against proposed in Advisor Center to state the save. The wording it gives, with the bracketed parts filled in, is:

*"compare today's book against the proposed one in [platform], which saves the proposed book to your library there as "[name]" (I can't delete it afterwards)"*

Accepting runs Step 4b, the comparison step, which saves the proposed book as a portfolio of its own. The acceptance counts as the advisor's agreement to that save.